**What a Claude champion does**

*My boss nominated me as our department's "Claude champion." What am I signing up for, exactly?*

Expect a mix of building, teaching and upkeep. You'll create 2–3 starter skills (instructions that tell Claude how to do a task) for your team, help colleagues audit their workflows and come up with use case ideas, and run a skills workshop for them.

You'll also own and maintain your department's plugins, which are packages of skills and connectors. Part of that is noticing when a sub-team needs its own plugin, for example Demand Gen as distinct from Marketing. Finally, you report what is and isn't working in the champions channel, and once a quarter you do a curation review of your department's skills.